A contributor preparing an experimental extension that organizes Model Context Protocol (MCP) primitives is expected to provide implementations in Python and TypeScript at a minimum, demonstrations that work end to end, and detailed integration instructions for other people. The expectation is worded as SHOULD, and it applies to the extensions kept in the repository of the MCP Progressive Disclosure Working Group.